A craft brewery's cellar assistant shows brewers no answer after they ask for the temperature of tanks 3 and 7. The developer's Python code prints whatever text comes back from `claude-opus-5-6` and has no way to notice that Claude is waiting for readings.

The signal is in the Claude API response. When Claude calls tools, `stop_reason` equals `tool_use`. The same assistant turn can hold several `tool_use` blocks, each one a separate request to run a tool, so two tanks can mean two blocks.

```python
if response.stop_reason == "tool_use":
    tool_uses = [block for block in response.content if block.type == "tool_use"]
```

The assistant then reads each tank, sends one `tool_result` per block together in the next user message, and requests Claude's answer.